**How do I mark a plugin as deprecated in my Claude Code marketplace?**

You can't, because Claude Code marketplaces have no deprecation state for a plugin. The closest option is to take the plugin out of your catalog, the `marketplace.json` file:

1. Remove the plugin's entry from `marketplace.json`.
2. In `renames`, map the plugin's name to `null`.
3. Optionally, set `forceRemoveDeletedPlugins`.

The first two steps make up the workaround, and the third is up to you. Keep in mind that this is a removal: the entry is gone from the catalog, so it isn't left listed with a "deprecated" label for users to see.